**Q: Once my job is up, can I use LinkedIn Hiring Pro in Claude to fix a typo, promote it, and sort applicants?**

No, all three fall outside what it does. LinkedIn Hiring Pro, the Claude marketplace plugin for eligible LinkedIn members, is limited to drafting, reviewing, and posting one free job. It does not create paid or promoted jobs, it does not edit or close existing jobs, and it does not manage applicants. Because the plugin can't edit an existing job, the place to look for a typo is the interactive review that LinkedIn opens before you select "Agree and post." The connector can show whether your job is live or under review.